OAuth remains the authentication method for Zoom GraphQL, according to the GraphQL guidance in the partner-built Zoom plugin for Claude. Moving to GraphQL does not bring a different auth scheme: the plugin's `graphql-queries.md` file says "Auth is still OAuth". That file, part of the `rest-api` skill in anthropics/knowledge-work-plugins, adds that the most common failure mode is missing scopes, meaning the OAuth permissions granted to the app.